**Context and conversation management on Claude Models on Google Cloud (Anthropic managed)**

Claude Models on Google Cloud (Anthropic managed) is the Claude API as run by Anthropic and reached through a Google Cloud project. It supports mid-conversation system messages in the Messages API. It also offers these context and conversation features in beta:

* Context editing
* On-demand compaction, with the tool runner compaction helper
* Threshold compaction
* Message threads
* Resumable Messages
* Mid-conversation tool changes
* Turn-scoped system messages